**`tool_choice` values refused during cache pre-warming**

`tool_choice` has two forms that the Claude Messages API rejects when `max_tokens` is 0: `{"type": "any"}` and `{"type": "tool", ...}`. Both force tool use, which is output, while `max_tokens: 0` exists to write the prompt cache and return before any output is generated. The response to such a request is an `invalid_request_error`. Tool definitions themselves are a normal target for pre-warming, with an explicit `cache_control` breakpoint on the last block shared with the follow-up request.